**Which Claude model IDs can reason between tool calls?**

That feature is interleaved thinking, and these models support it:

- **Fable:** `claude-fable-5-2`, `claude-fable-5-1`, `claude-fable-5`
- **Mythos:** `claude-mythos-5-2`, `claude-mythos-5-1`, `claude-mythos-5`, `claude-mythos-preview`
- **Opus:** `claude-opus-5-6`, `claude-opus-5-5`, `claude-opus-5`, `claude-opus-4-8`, `claude-opus-4-7`, `claude-opus-4-6`, `claude-opus-4-5-20251101`
- **Sonnet:** `claude-sonnet-5-6`, `claude-sonnet-5-5`, `claude-sonnet-5`, `claude-sonnet-4-6`
- **Haiku:** `claude-haiku-5-5`, `claude-haiku-4-5-20251001`

Two entries in the list come with a condition. Claude Opus 4.5 (`claude-opus-4-5-20251101`) and Claude Haiku 4.5 (`claude-haiku-4-5-20251001`) interleave only when you use the deprecated extended thinking along with the beta, whose header is `interleaved-thinking-2025-05-14`. In the Messages API, interleaved thinking is otherwise part of adaptive thinking and is on by default.